Getting actionable insights directly to agents is the purpose stated for one integration in the Claude marketplace on claude.com. Its listing says that connecting agents with BigQuery brings analytical data into their workflows, with better business results as the intended outcome. The integration that makes this claim is the Google Cloud BigQuery connector for Claude.